**Q: Claude called my `save_to_folder` tool, but there are no file contents in the arguments. What am I supposed to do with this?**

That is the first `tools/call` of an upload under the experimental MCP extension `io.modelcontextprotocol/files`. It carries the file's details and no bytes:

```json
"file": {
  "id": "file-1",
  "name": "Q3 report.pdf",
  "mimeType": "application/pdf",
  "size": 41204133,
  "digest": { "algorithm": "sha-256", "value": "..." }
}
```

Use it to decide whether you can take the file. Check that the user can write to the destination, then check the quota, the type, and the size. If everything passes, don't run the tool yet. Respond with an upload request, a result that asks Claude to send the file. Your server runs the tool when Claude calls it again with the same arguments.